**If someone edits an old project file a week after we add our CMEK, which key does its search entry use? We're on Claude Enterprise.**

Yours. With a customer-managed encryption key (CMEK) on Claude Enterprise, an update counts the same as a new addition: chats and project files that are added or updated once the key is in effect are indexed for search under your key. The key takes effect up to a day after you add it, so an edit made a week later is past that window. A file indexed before the key took effect and never touched since is different. Its index content remains under Anthropic's key until the file is updated or deleted.